Claude Sonnet 5.5, in Epic's account on the Claude Platform page, took on code for gameplay system architecture at a scale of tens of thousands of lines. Epic added three further observations from its early testing: the model "kept responses snappy," it handled tasks that ran for multiple hours, and it delivered results with less prescriptive prompting. All four points are Epic's own report of how the model performed for it.